**`sandbox.allowUnsandboxedCommands` in Claude Code**

`sandbox.allowUnsandboxedCommands` is a Boolean key in the `sandbox` block of a Claude Code settings file, and its default is `true`. While it is `true`, Claude can retry a command outside the sandbox by passing the `dangerouslyDisableSandbox` parameter, for example after the sandbox has blocked that command. The sandbox is the operating-system boundary that limits what Claude's commands can read and write. Whether a retry shows a prompt depends on the permission mode and the permission rules in effect.